**One feature, two keys: where CMEK coverage splits on Claude Platform**

Asking whether a feature "is covered" by customer-managed encryption keys (CMEK) sometimes has no single answer. Part of the data is encrypted with the key that the organization supplies, and part with Anthropic's key.

| Area | Customer's key | Anthropic's key |
| --- | --- | --- |
| Claude Managed Agents (beta) | Agent configurations, environments, webhooks, sessions and their events | Vault credential values, such as OAuth tokens and client secrets |
| Organization webhooks (beta) | Endpoint name, description, and signing secret, if the Default Workspace uses a key | Endpoint URL, event types, and every other field |
| Messages, files, and attachments | Content written once the key has taken effect, whether files arrive inline or through the Files API | Data written before the key took effect |

The first row splits by kind of value. Vault credential values are write-only and never appear in API responses. The request header values of OpenTelemetry destinations share both properties: Anthropic's key encrypts them, and the API never returns them.

In the second row, the split is by field and depends on one workspace. That dependence has an operational cost. For as long as Anthropic can't use the Default Workspace's key, organization webhook endpoints that depend on the key lose their events. The feature itself stays available on the Claude API under CMEK.

The third row splits by time, so two messages in the same workspace can be encrypted with different keys if one predates key setup. Backups and snapshots inherit the customer's key.